**Windows signing certificate renewal in Claude Desktop v2.37337.1**

The certificate that signs the Claude Desktop Windows app and its installer was replaced in v2.37337.1, released 2026-10-13. The new certificate was a renewed one from the same publisher. Rules that allow Claude by publisher were unaffected by the swap. Rules that pin the certificate itself needed attention: the new certificate had to be added beside the old one.